`resources` and `resources.add()` are the two entry points for files in a Claude Managed Agents session (beta). In the Python SDK, the first is an array passed to `client.beta.sessions.create()` and mounts files as the session is created. The second is `client.beta.sessions.resources.add()`, which attaches a file to a session that already exists:

```python
resource = client.beta.sessions.resources.add(
    session.id,
    type="file",
    file_id=file.id,
)
```

Here `file.id` comes from a Files API upload, a step that Amazon Bedrock sessions do not use. Each session supports at most 500 files.